**Q: Did the Go SDK's 1.0 release come with Claude 4 and the Files API? And was web search part of that launch?**

Neither was tied to 1.0.0. Claude 4 models, the Files API, the code execution tool and the MCP (Model Context Protocol) connector reached the Anthropic Go SDK (anthropic-sdk-go) in versions 1.1.0 and 1.2.0. Both were released on 2025-05-22, the day after 1.0.0, and both listed the same additions.

Web search is older than all of these. It was added in the pre-release version 0.2.0-beta.4 on 2025-05-18. A project on 1.0.0 therefore postdates web search support but predates Claude 4 models, the Files API, code execution and the MCP connector.